Amara designs the interface of a desktop MCP client and wants a small picture beside each linked file. Before choosing an image renderer, she needs to know which formats it has to handle.

In the Model Context Protocol (MCP) schema, version 2026-07-28, a `ResourceLink` (a pointer to a resource that the server can read) has an optional `icons` field, inherited from `Resource`. It is a set of sized icons that a client can display in a user interface.

Any client that supports rendering icons MUST support at least `image/png` and `image/jpeg` (including `image/jpg`), which are safe and universally compatible. Such a client SHOULD also support `image/svg+xml` and `image/webp`. SVG scales but requires security precautions, and WebP is a modern, efficient format. Amara treats PNG and JPEG as mandatory, then plans WebP and carefully handled SVG as the recommended additions.